**The recovery code planned for two outcomes**

A car dealership's tool resends a failed create for its trade-in valuation plugin and expects either success or a name conflict. This time it receives a `429` and crashes on the unhandled branch.

When a resent Create a plugin request in the Plugins API on Claude Platform returns anything other than success or `409 plugin_name_taken`, treat it like any failed upload and act on its status:

* `400`, `401`, `403`, or `413`: not stored; fix the cause.
* `429`: not stored; wait for `retry-after`, then resend.
* Another `409`: almost never stored; handle that specific conflict.
* `404`: almost never stored; check your IDs, and treat it as a `5xx` if no cause fits.
* `503` with `registration_pending`: stored; upload the files as a version of `details.plugin_id`.
* Other `5xx` or no response: possibly stored; check again.

These meanings cover one request, and SDK retries can send up to three.